**No `contained` rating without readable skill and command files**

The narrowest classification is out of reach, under today's rules, for a plugin version in which a command file or a skill's `SKILL.md` could not be read. Declaring an MCP server or a CLI still earns it `remote` despite the unreadable file. In the absence of those, it ends up `privileged` or with `null`, which means unclassified. These are the possible results in the `reach` field of the Claude Enterprise Plugins API.